**Review questions: turning Claude Tag off by default in Slack**

These questions concern Claude Enterprise organizations, the only ones with access to the beta Claude Tag API.

**1. Why isn't a list of approved channels enough?**
Any member can invite Claude to a public channel. A real limit has two parts: Claude is turned on in each approved channel, and it is off by default.

**2. Which part comes first?**
The approved channels come first, because turning off the default takes Claude away from channels that people are using.

**3. Where is the default, and who changes it?**
An organization owner turns off **Enable Claude Tag in Slack** in claude.ai, on the Slack page of Claude Tag settings (https://claude.ai/admin-settings/claude-tag/channels/slack). Claude Tag read-only mode, which stops people from turning Claude on by hand, is turned off beforehand if it is on, and turned on afterward.

**4. A member invites Claude to a new channel next month. Does Claude answer?**
No, provided that the default is off and `enabled` has been cleared on every workspace and unapproved channel that stored `true`. The new channel inherits the default, so Claude remains off.

**5. What happens to direct messages?**
Group direct messages lose Claude. One-to-one direct messages aren't covered by the procedure.

**6. Can an approved channel lose Claude anyway?**
It might, if the channel is shared across a Slack Enterprise Grid.

**7. How are one-to-one messages and a Grid's shared channels limited?**
The Claude Tag documentation treats both under "Limit Claude Tag to specific channels", at https://claude.com/docs/claude-tag/admins/restrict-access#limit-claude-tag-to-specific-channels.